`anthropic.TextBlock` is the Anthropic Go SDK type for a text content block in a Claude API reply, and its `Text` field holds what Claude wrote. Code reaches it by ranging over `message.Content`, calling `AsAny()` on each block and asserting the result to `anthropic.TextBlock`. The assertion's second value, `ok`, tells whether the field can be read.

```go
for _, block := range message.Content {
	if textBlock, ok := block.AsAny().(anthropic.TextBlock); ok {
		fmt.Println(textBlock.Text)
	}
}
```